A two-person IT team at a small agency wants Claude's sign-ins and role changes to appear alongside their other logs without anyone copying them by hand. The usual approach with the Claude for Government Compliance API is a small scheduled worker. It polls the API on a fixed interval, forwards each event to the HTTP ingest endpoint of the SIEM (the security log platform, such as Splunk or Microsoft Sentinel), and records a time watermark, which is the saved timestamp that tells the next run where to pick up.

The team needs to notice quickly if the job stops. The API serves the most recent 30 days of activity, so a worker that falls more than 30 days behind cannot recover the gap.